# Kubernetes compared with Docker Compose: recurring upgrade steps

Self-hosted Claude Managed Agents can be deployed on Kubernetes or on Docker Compose. Access comes by request to your Anthropic account team. Five customizations each bring a step that repeats at every upgrade, and they're spread unevenly over the two platforms.

**Shared by both.** A separate database role for migrations is the one customization of the five that applies to either platform. Because servers can't start without privileges on new tables, the role that the servers use must be named in the configuration:

| Platform | File | Setting |
| --- | --- | --- |
| Kubernetes | Server values file | `migrate.grantTo` |
| Docker Compose | `compose.config.yaml` | `store.migrate_grant_to` |

**Kubernetes only.** Three steps belong here: the egress gateway, the Files API, and your own sandbox image. Each one means building and pushing an image. The custom sandbox image also calls for a comparison first. Set your Dockerfile beside `kubernetes/sandbox/Dockerfile` from the new archive, and rebuild and push afterward. Sessions on a stale image can lack features, or they can fail to start.

**Docker Compose only.** The agent identity step moves a directory instead of building an image. The `agent-identity` directory contains the signing key for agent tokens and must be present in the new Compose directory:

```bash
cp -a <old-compose-dir>/agent-identity <new-compose-dir>/
```

Put `sudo` in front when the directory belongs to root. After copying, reapply your `volumes:` edit to the new `docker-compose.yml`.